**Five misreadings of Claude Platform changes from November 2026**

**"Self-hosted Claude Managed Agents is another name for self-hosted sandboxes."** It is broader. With the November 12, 2026 launch, the customer ran the whole Managed Agents service on its own infrastructure, not only the sandboxes. Access was requested through the customer's Anthropic account team.

**"Self-hosting means that model requests stay inside the server."** The customer's infrastructure stored agents, sessions, and session history. The server still sent model requests to a provider of the customer's choice, with Anthropic as the default.

**"The Activity Feed change erased old records and affected SSO logging."** Neither happened. On November 13, 2026, the Compliance API Activity Feed narrowed account-level activities, such as sign-outs, to members whose email domain the parent organization had verified. Entries recorded earlier remained, and the recording of SSO sign-ins was unchanged.

**"Output from a watermarked model always carries the mark."** As reported on November 16, 2026, text from Claude Opus 4.6, Claude Opus 4.5, Claude Sonnet 4.5, and Claude Haiku 4.5 carried Anthropic's text watermark on supported platforms. Two limits apply: the platform must be a supported one, and a request that gives `temperature`, `top_p`, or `top_k` a non-default value might produce text without the watermark.

**"A customer who links billing hands over control of its spending."** Linked billing, which entered beta on November 17, 2026, let a developer's customers pay for an app's Claude usage through their own Claude organization. Those customers could open the Claude Console and either set a spend cap for the app or unlink it.